`file`, `summary` and `failure_scenario` are the three required fields of every finding sent through Claude Code's `ReportFindings` tool (v2.1.196 or later), as typed in the TypeScript Agent SDK. `file` is the repo-relative path where the finding sits, `summary` states the defect, and `failure_scenario` gives the concrete inputs and state that produce the wrong output or crash. An optional `line` anchors the finding to a line number, counted from 1.